**Q: We're migrating our agents from cloud sandboxes to self-hosted ones. Will the GitHub mount that supplies our skills carry over?**

It won't. In Claude Managed Agents (beta), self-hosted sandboxes don't support GitHub repository resources, and a `github_repository` mount is what triggers the scan of `.claude/skills` at session start. Without the mount, there's no repository to discover skills from.

Repository skill discovery runs in cloud sandboxes. Any session that depends on loading skills from a GitHub repository needs to run in a cloud sandbox, so account for those agents before you move them to a self-hosted setup.